When someone in a Zoom meeting needs to switch from one breakout room to another, a web app needs two values: the ID of the room the person is going to, passed as `targetRoomId`, and the person's `userId`. According to the Breakout Rooms reference that ships with the Zoom plugin for Claude in Anthropic's knowledge-work-plugins repository, the Zoom Web SDK call for this transfer is `ZoomMtg.BreakoutRoom.moveUserToBreakoutRoom`.

```javascript
ZoomMtg.BreakoutRoom.moveUserToBreakoutRoom({
  targetRoomId: 'destination-room-id',
  userId: 12345678,
  success: (response) => console.log('Moved:', response),
  error: (error) => console.error('Error:', error)
});
```